On her first morning at a medical device company, Priyanka was told to get Claude Code ready for work on the health data standard the team uses. A colleague mentioned that Claude Code has an add-on for it but couldn't recall the setup steps.

The add-on is the FHIR Developer agent skill, which gives Claude Code specialized knowledge of HL7 FHIR R4, a standard for healthcare data exchange. Installation takes two slash commands in Claude Code, in this order. First, Priyanka adds the marketplace, the catalog that holds the plugin:

```
/plugin marketplace add anthropics/healthcare
```

Second, she installs the plugin from it:

```
/plugin install fhir-developer@healthcare
```

The skill is meant for healthcare software developers and integrators who build FHIR-compliant REST APIs, convert healthcare data to FHIR format, or implement clinical data validation.